Support tickets arrive at a company that sells a warehouse-scheduling assistant. A shift supervisor at one customer clicked the button to have Claude usage charged to his employer, reached Claude's page, and could not approve the app.

The first thing to check is his role. For Linked billing, the Claude Platform OAuth feature (in beta) that lets customers pay for a product's Claude usage through their own Claude organization, approval requires the Admin or Billing role in the customer's organization. Someone without either role can't approve. If the supervisor holds neither, support can ask him to find a colleague with one of those roles, who clicks the "Link your Claude organization" button and approves on `auth.claude.com`. The company can also mention the two roles in its onboarding text.